A help desk lead at a county office keeps getting the same question from new users of Claude Desktop: the sign-in screen shows two choices, and they don't know which to pick. Some choose claude.ai by mistake instead of the agency's Claude for Government sign-in.

The fix is the `disableDeploymentModeChooser` key in the device's configuration profile. Set to `true`, it hides the claude.ai sign-in option in Claude Desktop. On Windows, under `HKLM\SOFTWARE\Policies\Claude`, the line is:

```text
"disableDeploymentModeChooser"="true"
```

Claude for Government also sends this setting to the app, but that does not make it optional: the profile must set it too. It sits beside `bootstrapUrl`, the address that points the app at Claude for Government. The app reads managed configuration at launch, so on devices where it is already running, users should fully quit it and reopen it.